**Teaching the Auto mode classifier about your organization**

Administrators of Claude Desktop on 3P can describe trusted internal services to Auto mode's safety classifier and give it extra rules for what to allow and what to block. One setting covers tasks and Code sessions alike, even sessions on an SSH host, though it stops short of a `claude` command started from a terminal or a session's shell. That setting is `autoModeRules`, and it accepts the same value as the `autoMode` settings of Claude Code.